Each request from a bike-share rebalancing assistant carries a one-line note of how many docks are empty, and that note changes constantly. The developer has to decide where in the request it goes.

Prompt caching on the Claude API reuses an unchanged prompt prefix up to a cache breakpoint, so changing text belongs at the end of the newest user turn, after the last breakpoint.

Anthropic measured the difference on August 18, 2026, with a 20-issue triage job on Claude Sonnet 5, the 5-minute cache, and three runs per placement. A 25-token status line at the front of the system prompt cost $4.12 USD to $4.47 USD per run, averaging $4.24 USD. The same line at the end of the newest user turn, after the last cache breakpoint, cost $0.55 USD to $0.61 USD, averaging $0.59 USD.